# Troubleshooting middleware in the Anthropic PHP SDK

These entries concern middleware, meaning code registered through the `middleware` request option that wraps each HTTP request to the Claude API and passes it along by calling `$next`.

**My middleware ran three times for one `messages->create` call.**
The chain sits inside the SDK's retry loop and executes once per HTTP attempt. By default the SDK retries certain errors up to two times, making three attempts in total, and each one passes through your code.

**My `try`/`catch` around `$next` never sees the API error for a 429 or 500.**
`$next` hands back a response whatever the HTTP status is. The SDK's typed exceptions are raised later, after the entire chain has returned. Examine the response instead; at that point you can inspect a 4xx or 5xx response or substitute another.

**The SDK can't decode a response after I logged its body.**
Reading consumes the body. Rewind it afterwards, or return `$response->withBody(...)` carrying a new body.

**Body logging breaks streaming.**
Rewinding is impossible for a streaming body. Leave it unread and pass the response through.

**An exception from my middleware arrived as `APIConnectionException`.**
It was a PSR-18 `ClientExceptionInterface`, which the SDK treats as a connection error.

**Throwing from my middleware triggered another attempt.**
`Anthropic\Core\Exceptions\RetryableException` asks the SDK to retry the attempt. When the retries are used up, you receive that exception as it was thrown. Apart from this class and the PSR-18 interface above, exceptions thrown by middleware propagate to your code without change.